The `/customer-research` skill in Anthropic's customer-support plugin calls for escalation or verification in four circumstances that depend on the situation more than on the topic. The answer could set a precedent or create expectations; the research turned up contradictory information in its sources; the answer requires specialized expertise that is lacking; or the customer is at risk and a wrong answer could make matters worse.